Starting sessions and defining agents are separate jobs in Claude Managed Agents, and the recommended arrangement gives them separate owners. Opening a session with a saved agent ID is data-plane work, handled by the application, for instance with the beta method `client.beta().sessions().create` in the Anthropic Java SDK. Creating or updating an agent or an environment counts as control-plane work, and it goes to the Anthropic CLI, `ant`.